**Rendering modes of the Zoom Video SDK for Web**

The rendering modes of the Zoom Video SDK for Web are four options listed in the partner-built Zoom plugin's Video SDK Web reference (anthropics/knowledge-work-plugins): WebRTC mode, WebAssembly mode, canvas rendering and video element rendering. WebAssembly mode is the default. WebRTC mode provides direct streaming and is switched on with the `webrtc` option when the client is initialized.

```javascript
await client.init('en-US', 'Global', {
  patchJsMedia: true,
  webrtc: true  // Enable WebRTC mode
});
```